The P-384 certificate change affects three hosts: `api.anthropic.com`, `platform.claude.com`, and `claude.ai`. Their TLS certificates are switching to keys on the P-384 curve. Most clients keep working with no changes. Two preparation steps apply now to anyone connecting to the Claude API or the other two hosts. One is to confirm that the client, or any proxy in the path, supports P-384. The other is to remove certificate pins, whether the pin targets a leaf certificate or an intermediate certificate.